**Q: I've got a contract playbook and a stack of vendor agreements. Is there a Claude tool that checks one against the other, and what does it actually output?**

Yes. Anthropic's Claude for legal teams page (claude.com/solutions/legal) describes a legal artifact for this. Legal artifacts are ready-made templates that a team can edit. You attach your playbook and the contracts you want checked, and Claude gives each clause one of four marks: standard, fallback, deviation, or missing. The contract's quoted wording appears beside your team's position, so a reviewer can compare the two directly. When something needs sign-off, it goes to the right approver.